**Testing or halting a Claude Managed Agents schedule**

Trying out a scheduled deployment in Claude Managed Agents does not require waiting for its cron time, since one call starts a run at once:

```
POST /v1/deployments/:id/run
```

That call stays available even while the schedule is on hold. Putting it on hold is the pause action, which stops future triggers, records a `paused_reason` and leaves running sessions alone. Occurrences missed in the meantime are not made up after unpausing; the schedule picks up at the next one. Ending a deployment for good is the archive action, which is terminal.